The single-cell-rna-qc skill in Anthropic's bio-research plugin lists gene name patterns for mouse (Mus musculus) in its scverse quality control guidelines. These patterns identify three gene classes in single-cell RNA-seq data:

```
Mitochondrial genes: mt-*
Ribosomal genes:     Rpl*, Rps*
Hemoglobin genes:    Hb* (but not Hbp1)
```

The mitochondrial prefix is lowercase, as in mt-Nd1 and mt-Co1. The ribosomal prefixes have only the first letter capitalized. Hbp1 begins with Hb but is excluded from the hemoglobin group.